The Owner of a university library's Claude Enterprise organization gets a message from a developer: "I need the ID and domain so claude.ai can reach our catalog MCP server." He has never done this and is tempted to start with something called "test".

The developer is asking for an MCP tunnel. Once the organization has access to MCP tunnels, the Owner goes to **Organization settings > Tunnels** in claude.ai, clicks **Create tunnel**, and enters a name. That name can't be changed later, so a lasting one is better than "test".

He then copies two values: the **Tunnel ID**, which starts with `tnl_`, and the **Domain**, which looks like `abc123.tunnel.anthropic.com`. He gives both to the developer. The tunnel's tokens travel differently, through the organization's secrets manager.